**Q: How does an MCP server tell whether a sampling result is the answer or a request to run more tools?**

Read `stopReason`. In Model Context Protocol sampling with tools, `"toolUse"` marks a result in which the LLM requests tool calls, while `"endTurn"` marks the final text response, an assistant message with text content:

```json
{
  "role": "assistant",
  "content": {
    "type": "text",
    "text": "Paris has slightly warmer and drier conditions today."
  },
  "model": "claude-3-sonnet-20240307",
  "stopReason": "endTurn"
}
```

On `"toolUse"`, the server executes the tools and sends another `sampling/createMessage` request with the results. On `"endTurn"`, the server processes the result and may still continue the conversation. Sampling is deprecated as of protocol version `2026-07-28`, and existing implementations SHOULD migrate to direct LLM provider APIs.